**`clear_tool_uses`**

`clear_tool_uses` is the name the Claude Cookbook on context engineering (published March 20, 2026) uses when teaching tool-result clearing, the strategy that Anthropic's API provides through context editing. It caps token growth within a session. It applies when an agent's context is dominated by large tool results that can be fetched again, such as file reads and API responses. The cookbook also covers testing clearing configurations against a workload's own tool-use pattern.